**Looking for the speed switch in a browser session**

Chloe, a product manager who fixes small copy bugs herself, uses Claude Code on the web. A teammate told her about a toggle for quicker responses in cloud sessions, but she has searched the settings pages and found nothing.

The control is in the composer, the box where she types her messages. Claude Code 2.1.281, released September 23, 2026, added a Fast mode switch to the composer's model menu in cloud sessions of Claude Code on the web. Two conditions must both hold for it to appear: her plan includes fast mode, and the selected model supports it. Chloe opens the model menu and looks for the switch there. If it is absent, she checks which model is selected and whether fast mode is part of her plan.